Someone who remembers support.anthropic.com as the place for Anthropic's help articles is recalling the Anthropic Help Center, a name and address that were replaced on September 16, 2025. That day Anthropic brought its developer offerings under the Claude brand, and the help site received the URL support.claude.com. Its name from that point was the Claude Help Center.